The batch scheduler at Fatima's lab kills every job at a fixed deadline. One of those jobs is a Claude Code self-hosted runner, the process that executes cloud sessions on an organization's hosts, and it keeps dying with sessions in progress.

For infrastructure that kills the runner at a known time, `--retire-at <epoch-seconds>` retires it at an absolute Unix timestamp. Fatima picks a moment that leaves a margin before the scheduler's deadline:

```bash
--retire-at 1790000000
```

The unit is seconds. Values before 2001 or after the year 5138 are out of range, and the two forms treat them differently: the flag rejects such a value, while the variable `SELF_HOSTED_RUNNER_RETIRE_AT` ignores it. A millisecond timestamp such as `1790000000000` lies beyond that range. No retirement time is set by default. Self-hosted environments are in public beta on Team and Enterprise plans.